**Q: I spotted an `attributes` field on Claude API federation rules. Can I use it to pull named values out of the JWT claims?**

Not yet. The `attributes` field is meant for that purpose: it is a map of CEL expressions in the form `{name: expr}` that extract named values from claims. It is not yet supported, however. Sending any non-empty value to `POST /v1/organizations/federation_rules` is rejected with a 400 error, and the field is always null in a returned `FederationRule` object.

The field is optional, so omit it when you create a rule. If your goal is to decide whether the rule applies based on claims, use `match.claims` or the CEL expression in `match.condition` instead.